**Where Claude Approvals reports its result**

Claude Approvals shows its result in two places on a GitHub pull request. The first is the **Claude Approvals** check, found in the list of checks at the bottom of the **Conversation** tab. Its title, the text beside its name, gives the approval status, for example **Waiting on human review from any person (1/2)**. The second is Claude's comment in the conversation, which gives the reasons for the result. As the result changes, Approvals edits that same comment, so it stays where it first appeared.